**The agent's shell never holds the real API key**

A script run through the `bash` tool in Claude Managed Agents can authenticate to an outside API while seeing nothing but a placeholder for the key. The true value is swapped in at egress, as the request goes out. The stored secret stays out of view elsewhere too, since credentials on this platform are write-only. To get this handling for an API key, supply it at session setup as an `environment_variable` credential.